`prompt_too_long`, `model_not_found` and `unavailable` are `error_code` values that the Claude API's advisor tool (beta) can return in an `advisor_tool_result_error`. The first means that the conversation transcript exceeded the context window of the advisor model, which the executor model consults for guidance. The second means that the advisor model configured on the tool is not available. The third, `unavailable`, stands for any other advisor failure. The executor continues without further advice after any of them.